**Q: How does the agent know what's inside a memory store? I've named mine things like "store-2" and put our ticket number in the other field.**

The `description` field does that job. When you create a memory store in Claude Managed Agents (public beta, header `agent-memory-2026-07-22`), its `description` is passed to the agent so that it knows what the store contains. Write it for the model, not for humans. A ticket number means something to your colleagues but says nothing about the contents, so state them plainly, as in this Python call:

```python
store = client.beta.memory_stores.create(
    name="User Preferences",
    description="Per-user preferences and project context.",
)
```

Stores support `update`, unless they have been archived.